**Writing an async browser driver in Python**

An application built on `AsyncAnthropic` needs a browser toolset driver whose methods are coroutines: each member, the `_browser_state` report and `close` are written with `async def`. The Anthropic Python SDK's base class for this is `BetaAsyncAbstractBrowserToolset20260801`. A partial driver, with `self.backend` as your own async browser client:

```py
from anthropic.tools.browser import BetaAsyncAbstractBrowserToolset20260801, BetaToolsetCallContext
from anthropic.types.beta import BetaBrowserLeftClickInput

class MyAsyncBrowser(BetaAsyncAbstractBrowserToolset20260801):
    async def left_click(self, context: BetaToolsetCallContext, input: BetaBrowserLeftClickInput) -> None:
        await self.backend.click(input.target, input.tab_id)
```

Generated inputs, blocks and `*Param` types live in `anthropic.types.beta`, errors such as `ToolError` in `anthropic.tools`, and driver and result classes in `anthropic.tools.browser`.